Priya, an IT analyst at a logistics firm on a Claude Enterprise plan, noticed that a planner's chat message total looked low next to his older figures, even though he said he used Claude all day.

She was reading `chat_cowork_unified_metrics.chat.message_count` from List User Activity (`GET /v1/organizations/analytics/users`, which needs an API key with the `read:analytics` scope). That field counts chat messages sent while a member had Chat and Cowork unified turned on, meaning Cowork's features inside claude.ai chat. A chat can start counting as a Cowork session, for example when Claude runs code or edits a file in it. Messages sent later in that chat can then land in `chat_cowork_unified_metrics.sessions.message_count`. Priya should look at that sessions figure too, and she should not set the unified chat count directly against `chat_metrics.message_count`.